Some web tool settings have to be left behind when a Messages API loop migrates to the Claude Managed Agents beta. While configuring the `web_search` and `web_fetch` entries in the agent toolset's `configs` array, a developer will find three Messages API fields unavailable: `cache_control`, `citations`, and `max_uses`. In Java and PHP, the first and last of these are written `cacheControl` and `maxUses`.